# Decision guide: when to skip subagents in Claude Code

Subagents are isolated Claude instances that work in their own context windows and report results to the main Claude Code conversation. They are not free. According to Anthropic's April 7, 2026 guide, each one spins up its own context, consumes tokens and puts a layer of indirection between the developer and the work. That price is justified when context isolation, parallelism or a fresh perspective actually helps. The questions below identify the cases where it is not.

**Does each step depend on the full output of the steps before it?** Stay in one session. When step two needs all of step one and step three needs both, a single conversation is usually cleaner than a relay of subagents passing state through files.

**Would two agents edit the same file?** Keep tightly coupled changes in one context window, because parallel edits to a single file invite conflicts.

**Is it a quick fix or a focused question?** Ask in the main conversation. The overhead of delegating outweighs the benefit.

**Is this one more custom specialist added to an already long list?** Reconsider. Too many options make Claude's automatic delegation less reliable, and the guide says most teams end up with a handful of well-scoped agents.

**Must the agents communicate with each other?** Subagents cannot do this, since they report only to the main conversation. Anthropic points to agent teams for such work. Agent teams coordinate across separate sessions rather than within one, which makes them heavier and more expensive.